**Spotted a `thread` field in a Claude API example. Is it a free-form label I can attach to any request?**

No. The `thread` field belongs to the Message Threads feature of the Claude API, and it comes with rules of its own that your code has to follow. It also doesn't combine with everything, because some features are unsupported with Message Threads. List the features that your requests rely on today and compare them with the unsupported ones before you add the field. Two further points are specific to Message Threads: the feature has its own availability and its own data retention terms. Look up both for threads specifically instead of carrying over what you know about other Claude API features.